**Our planner likes Word files. Am I right that breakdown-to-next-report can save one, as long as the content also shows up in the chat?**

Yes. This Claude for Manufacturing skill tells Claude to print every document it produces in the reply, in full, and saving a copy as well is fine. The copy should be Word or Excel, never `.txt`, following the rules in `../../shared/replies.md`. What the skill rules out is a file delivered in place of the reply. Its reasoning is that the person reads the reply, and every delimited block and outbound check lives there, so a document that exists only on disk "has been neither seen nor checked."